A context window reset would ordinarily cost a long-running Claude agent the facts it had gathered. Claude Platform addresses this by giving Claude somewhere to record facts and look them up again afterward. The addition fits a research agent, a coding agent or any other combination, since the existing tools keep behaving exactly as before. The Anthropic-provided tool with this independent, or orthogonal, role is the memory tool.